**Failed resuming requests: an error-to-fix table**

A resuming request is one that carries a resumption token in Resumable Messages, a Claude Platform beta. Its failures sort into three groups.

| Failure | Action |
| --- | --- |
| 429, 5xx, stream `error` event, or no response | Resend with the same token |
| 400 with a `resumption_` code | Apply that code's fix |
| `thread_` code on a message thread | Follow the thread error steps |

Resending has a cost: the API bills every retry that it serves, and server tools can run again.